`get_scale_factor` is a Python helper for Claude API computer use integrations that returns the ratio by which a screenshot should be shrunk. It targets the limits of models earlier than Claude Opus 4.7: 1,568 pixels on the long edge and 1.15 megapixels in total. `capture_and_resize` and `perform_click` stand for the application's own functions.

```python
import math

screen_width, screen_height = 1512, 982


def get_scale_factor(width, height):
    long_edge_scale = 1568 / max(width, height)
    total_pixels_scale = math.sqrt(1_150_000 / (width * height))
    return min(1.0, long_edge_scale, total_pixels_scale)


scale = get_scale_factor(screen_width, screen_height)
screenshot = capture_and_resize(int(screen_width * scale), int(screen_height * scale))


def execute_click(x, y):
    perform_click(x / scale, y / scale)
```

Dividing by `scale` maps Claude's coordinates back to the screen before the click.